**`/.well-known/mcp-registry-auth` needs a public address**

The HTTP verification endpoint, `/.well-known/mcp-registry-auth`, must be reachable at a public address for `mcp-publisher login http` to succeed with the official MCP Registry (in preview). By design, the Registry refuses addresses that resolve to loopback, private, link-local or carrier-grade NAT ranges. A common failure involves an `AAAA` record, the DNS record for IPv6, that points at an unreachable address. If the Registry can reach none of the domain's public addresses, verification fails, even when IPv4 works in a browser.